**Q: When users import from the third-party Claude app, they still confirm each local MCP server before it starts, right?**

Not where device management turned the import on. Claude Desktop v2.42304.0 (2026-10-15) changed the import from Claude (third-party) in that case. Previously, each local MCP server waited for the user to confirm its command and settings.

After the change, Claude does the following after the import without asking for confirmation: it adds local MCP servers and starts those that were on, installs the desktop extensions and uploaded plugins that the organization allows, and, where the organization allows skill creation, uploads skills that grant tools or declare hooks. Organizations under the HIPAA restriction get none of these.